**My callbacks on async Claude requests do blocking database writes. Java SDK. Anything to configure?**

Yes: give the client your own executor. Version 3.12.0 of the Anthropic Java SDK, released on 2026-11-20, added a client option named `completionExecutor` for this case. An application whose async callbacks block should pass an executor there in place of the default.

The default is a dedicated pool of up to 64 threads, which runs async requests along with any callbacks chained onto the futures they return. A callback that waits on a database holds one of those threads while it waits. Once all 64 are busy, work runs in the thread that submits it, possibly the one that made the call. Passing an executor with `completionExecutor` moves the async work onto threads that you manage.